An architect maintains a home-grown scheme that sorts Model Context Protocol (MCP) tools into categories, and it only works with his own client. He wants a sense of what the community effort will deliver, and in what order, before planning a migration.

The MCP Progressive Disclosure Working Group sets success criteria in three stages. In the short term, it aims for documented consensus on requirements and an evaluation of existing approaches. In the medium term, it aims for a clear recommendation on whether the answer is a convention, a protocol extension or both. In the long term, the goal is an interoperable grouping convention across MCP servers and clients. The cross-client compatibility he is missing is the long-term target, so his roadmap should expect requirements work and a recommendation to come first.